**When Claude Code started retrying dropped binary downloads**

A single lost connection used to end a Claude Code binary download on the spot, with no second attempt. That was the behavior in releases earlier than v2.1.202, and the only explanation printed was the word `aborted`. Starting with that version, the download is retried, and `The connection dropped while downloading the update` appears if the retries don't recover.